A tenant-facing apartment app on Claude Opus 5 handles two kinds of work. Trash-pickup questions cost more than they should, while splitting utility bills among roommates deserves more careful reasoning.

Effort addresses both. Set at `output_config.effort` in the Claude API, it controls how much work goes into the whole response. Lowering it cuts cost and latency by scaling everything down, thinking included:

```json
{"model": "claude-opus-5", "output_config": {"effort": "low"}}
```

For bill splitting, the developer goes the other way: raise effort first, for example to `"high"`, then steer thinking from the prompt. That produces more frequent or deeper thinking.

The `thinking` field does a different job, which is setting whether Claude thinks in thinking blocks. Claude Opus 5 uses adaptive thinking when the field is absent, so here only effort needs to differ between the routes.